# Decision guide: working with a Git repository in a Cowork task

Claude runs the shell commands of a Cowork task in a virtual machine (VM) when the task runs on your computer. How to handle a repository depends on where it's hosted and which way the data moves. In every case, your network settings must allow the host.

**The repository is on Azure DevOps or AWS CodeCommit.** Choose the `https://` URL, not an SSH remote. Starting January 4, 2027, shell commands in the VM might not connect to servers whose only options are finite field Diffie-Hellman key exchange or DSA keys, and HTTPS URLs are the way to deal with that for these two services.

**You need to download from GitHub.** `github.com` is a download-only host in tasks: `git clone`, `git fetch` and `git pull` work over HTTPS, while SSH remotes (`git@github.com:`) are blocked. Use the `https://github.com/` URL.

**You need to push to GitHub or publish a package.** `git push` to `github.com` is blocked, as is publishing to `registry.npmjs.org`, `registry.yarnpkg.com` or `crates.io`. Have Claude edit the files in a folder that you connected to the task. Next, open a terminal on your own computer, change to that folder and look over the edits. Commit and push them, or run the publish command, yourself.

**The upload block might not apply to you.** It's lifted when **Which sites to allow** is **Any website**, or when your organization's **Domain allowlist** is **All domains**. Claude Desktop also doesn't block these uploads when your organization deploys it with its own model provider.